# Planning meeting notes: an invoice-entry agent on Amazon Bedrock

**Project.** An agent built on Claude reads supplier invoices in PDF form and types the totals into a web form. A second phase adds an older desktop accounting program. All calls go to Amazon Bedrock's `bedrock-runtime` endpoint, which has two APIs, InvokeModel and Converse.

**Item 1: which API reads the invoices?** Either can. PDF support for Claude is offered through both Converse and InvokeModel, so this part of the job leaves the choice open.

**Item 2: which API fills in the form?** InvokeModel. The browser use toolset is available through that API on select models, and a request turns it on with an entry of type `browser_toolset_20260801` in the `tools` array. *Decision:* the team uses InvokeModel for the whole agent, because it covers the PDFs and the toolset alike.

**Item 3: will phase two force a model change?** No. The desktop program calls for the computer use toolset, which is a `tools` entry of type `computer_toolset_20260801`, also through InvokeModel. Both toolsets work on the same models, so any model that qualifies for browser use on `bedrock-runtime` also qualifies for computer use. *Action:* confirm that the candidate model is listed for browser use on this endpoint.

**Item 4: can a month of invoices go in one request?** Possibly not. Bedrock limits a request payload to 20 MB, and large documents or many images might hit that limit before the token limit. A passing token estimate therefore doesn't show that the request fits. *Action:* check the byte size of each payload before sending it, and divide the invoices across requests when a batch is too large.